# Glossary for developers new to outcome-oriented sessions

These terms come up when working with outcomes in Claude Managed Agents.

**Managed Agents API.** The API through which outcomes are used. Its status is beta, it supports outcomes on all models, and outcomes require the beta header `managed-agents-2026-04-01`.

**Outcome.** A definition of what a session's end result should look like and how its quality is measured. The agent self-evaluates and iterates toward it.

**Rubric.** A required markdown document that describes per-criterion scoring.

**Grader.** An evaluator that the harness provisions automatically when an outcome is defined. It works in a separate context window and explains which criteria passed or failed.

**Vault.** The authentication feature of Managed Agents. With vaults, a developer registers credentials per user when creating sessions.

**Mounted file.** A file that a developer has uploaded and mounted in the sandbox, so that it can be read and processed there. Deliverables travel the other way: the agent writes them to `/mnt/session/outputs/`, and the developer lists them through the Files API with the session ID as `scope_id`.

**Applicable endpoints.** The endpoints that the Managed Agents data handling terms cover, namely `/v1/agents`, `/v1/sessions` and `/v1/environments`. Under those terms, Managed Agents is not HIPAA eligible, and it is not eligible for zero data retention apart from self-hosted Managed Agents under Legacy ZDR.

**ZDR.** The abbreviation for zero data retention.